**Q: Claude committed everything in my Claude Code cloud session, so my changes are safe if the environment expires, right?**

Only if those commits were pushed. When a cloud session's VM is reclaimed, anything that existed only on that VM is not restored, and that includes unpushed commits as well as file edits. Reopening the session from claude.ai/code gives you a fresh VM with the conversation history, but not those changes.

In an Anthropic-hosted environment, reclamation can follow a period of inactivity, and it happens to active sessions within 30 days of the VM's creation. If your session can push to a repository, ask Claude to commit and push as the work progresses.